**Why does losing files come up as a risk of *unpausing*? I'd have expected the pause itself to be the dangerous part.**

Both steps carry a risk, for different reasons. On a self-hosted Claude Managed Agents server, the pause ends sandboxes, which removes files outside a `/workspace` volume. The risk at unpause comes from idle time, which can keep counting while the agent is paused. A session that has gone past its idle limit can lose its `/workspace` volume soon after you unpause the agent.

To avoid that, reset the idle time first. An administrator waits until the agent's status is `paused` and then, just before unpausing, sends an update session request with no changes to each session that is idle or `paused`.